**Org-level spend limit before a Claude Team to Enterprise migration**

The org-level spend limit is a cap on spending for a whole Claude organization. Once it is reached, all users lose access immediately, and access returns only when the limit is raised or the new month begins. For this reason, an organization that previously set a spend limit on its Claude Team plan should consider increasing it before the go-live date of its migration to Enterprise, so that users aren't locked out.